**Can I leave `initial_events` empty on a Claude scheduled deployment and let the agent figure out its job from its configuration?**

You can't. A scheduled deployment in Claude Managed Agents (beta) requires one or more initial events, and those events start the work in every session the deployment launches. Two event types qualify: `user.message` and `user.define_outcome`. In the Python SDK, a message event looks like this:

```python
initial_events=[
    {
        "type": "user.message",
        "content": [{"type": "text", "text": "Run the weekly compliance scan."}],
    },
],
```

If you define the deployment in a file for `ant apply`, write the instruction as text below the frontmatter. That text becomes the `user.message`.